Which should a team tackle first: a breakpoint in a questionable spot, or a system prompt that embeds the date? The date comes first. On the Claude API, a changed byte invalidates every prompt cache breakpoint after it, so a well-placed marker cannot help a prefix that keeps shifting. The same priority goes to tools or a model that change mid-conversation, and to side calls such as sub-agents that rebuild the parent's `system`, `tools` or `model`. Positioning `cache_control` is the step that follows those design fixes.